Developers whose history is handled by the Claude Agent SDK, Claude Managed Agents, claude.ai or Claude Code have nothing to change for Claude Fable 5.2's prefix check, the test that rejects thinking blocks once earlier content is edited. Those who build `messages` themselves need substitutes for two habits. Altering instructions or tools midway should go through mid-conversation system messages, where the platform offers them. Reducing a context that has grown too large should be left to the server, through compaction or context editing.